A mobile developer keeps a scratch file of text she copies into Claude Code. It holds the prompt she uses to begin each release, a multi-step incident playbook she has now pasted three times, and notes on how her company's endpoints are laid out.

All three are material for skills. A Claude Code skill is a markdown file of instructions, knowledge, or workflows, and it fits reusable content, reference docs, and repeatable tasks. Two triggers apply to her file. A prompt typed again and again to start a task should be saved as a user-invocable skill, such as `/deploy` running a deployment checklist. A playbook or multi-step procedure pasted into chat for the third time should be captured as a skill too. Her endpoint notes match the reference case: an API docs skill containing endpoint patterns.